An event-ticketing company wants its Go reporting tool to show Claude costs by venue, using a label set on each project. The output lists no venue on any line.

Those labels are project tags, reported by the Usage and Cost Analytics API in beta (header `analytics-usage-cost-2026-08-24`). When all rows look empty, there are two things to check.

First, the request may not group by a tag. Without that grouping, `tags` is `null` on every row. Go and C# call the field `Tags`; the empty value is `nil` in Go and Ruby, `None` in Python and `Optional.empty()` in Java.

Second, the code may look up the value under a different spelling. The lookup has to use the tag key as it's stored, which is the spelling that appears in the rows. Printing one row reveals it.